MCP tunnels are how Claude Managed Agents (beta) connects to private MCP servers. They are one of two supported routes to a server that speaks MCP, the Model Context Protocol. The other route covers remote MCP servers, which Managed Agents connects to when they expose an HTTP endpoint.